**A deploy script that ends too early**

The release script at a marina-booking company stops as soon as the cluster accepts the new configuration. Nobody can tell from its output whether the pods that carry Claude's tool calls were actually replaced.

Two `kubectl` commands belong after any Kubernetes deployment of a change to a Claude Enterprise MCP tunnel, whether it went out through Helm, Argo CD or `kubectl apply`:

```bash
kubectl -n mcp-tunnel rollout status deployment/mcp-tunnel
kubectl -n mcp-tunnel get pods -l app.kubernetes.io/component=gateway
```

The first watches the rollout. The second lists the pods labeled `app.kubernetes.io/component=gateway`, where the developer looks for no remaining old pod and a Ready state (connected to Anthropic) on each new one. With Helm, both can be chained onto `helm upgrade` with `&&`. If the install has another name, that name replaces `mcp-tunnel` in both commands.